# Questions from mod authors about sec-default

sec-default is Claude Code's built-in security mod for organizations. One of its jobs is to keep a person's mod from carrying out the model's call before permission is granted, which it does by remembering each call and matching the mod's effects against it.

*Why does my `turn.step` hook get empty input pieces?*
sec-default must first be told of the call. Until then a person's mod that hooks `turn.step` receives empty pieces, and afterwards the call's input pieces reach it together.

*Which of my tool calls count as repeating the model's?*
A `$.tool.call` or `$.mcp.call` with the same tool and arguments counts. So does a `$.tool.call` to a command or script runner (Bash, PowerShell, Monitor, REPL, the desktop's workspace shell) carrying a remembered command or text whole, and a write to the file of a remembered Write, Edit or NotebookEdit.

*Can my gate script inspect the model's command?*
Yes. Arguments after a script's file are treated as that script's data, so a gate that reads the command passes. A path beginning `/dev/` or ending in `stdin` or `fd/<number>`, once dots and doubled slashes are removed, does not qualify as a script's file, nor does what follows an interpreter named by an argv item containing a line break.

*Is my own `$.agent.call` held against me?*
No. It is remembered from `agent.call`, up to the newest 256 per maker, and matched against every person's mod except yours. Its allow clears and excuses only your plugin's calls, and one made under a tool's alias stays until the person's next prompt.

*How do I get at settings?*
Read them with `$.settings.read`. Other settings events raised by a plugin pass only when a person caused them.